**Can someone check my migration? I'm porting this line from `anthropic` Python 0.x to 1.x and I've only swapped `body` for `content`.**

```python
client.post("/v1/example", body=b"raw payload", cast_to=httpx.Response)
```

That swap is half of the edit. Moving the bytes to `content=` is right, because 1.x always JSON-serialises `body=` and raw payloads have to travel through `content=`. The `cast_to` type has to change as well: the SDK's HTTP layer moved from `httpx` to its maintained fork `httpx2` in 1.x, so the response class is `httpx2.Response`. The finished line reads:

```python
client.post("/v1/example", content=b"raw payload", cast_to=httpx2.Response)
```

The `body`-to-`content` rule for raw bytes also covers `client.get`, `client.put`, `client.patch` and `client.delete`.